**Hi, first week with the Claude Tag API. List Slack Channels doesn't include #design at all. Which settings do I write down for it?**

Use its workspace's settings, provided the channel simply isn't set up. Channel lists in the Claude Tag API (beta, Claude Enterprise organizations only) hold only the channels that are set up. Every other Slack channel stores no settings of its own, so it follows its workspace.

To confirm, look the channel up by its Slack ID, and in a Slack Enterprise Grid try the Grid's ID too. If nothing is found, read the workspace with `include_inherited` set to `true`. One exception applies: in a channel shared across Grid workspaces, Claude might use only your Slack defaults, the organization-wide values set in claude.ai.